**Bedrock's data retention setting: account, region, project**

The Amazon Bedrock data retention setting covers your AWS account in each region where you set it, and a project can carry a setting of its own. This matters when adopting Claude Opus 5.6. If retention was switched on earlier, for example to use Claude Fable, and the account isn't confirmed for zero data retention, prompts and responses for Claude Opus 5.6 are retained as well.